The guide "Zero Trust for AI agents," which Anthropic published on May 27, 2026, describes the current threat landscape for AI agents. The threats it names include prompt injection, tool poisoning, identity and privilege abuse, memory poisoning, and supply chain attacks. This survey of threats is part of a framework for deploying autonomous AI agents in the enterprise.